**Where on-demand video channels live in the Zoom Events API**

An integration that works with Video On-Demand (VOD) channels in the Zoom Events API needs a hub ID, because the channels belong under a hub rather than an event. Sending GET to the hub's channel collection returns the list of channels, and sending POST creates a new VOD channel.

```
GET  https://api.zoom.us/v2/zoom_events/hubs/{hubId}/vod_channels
POST https://api.zoom.us/v2/zoom_events/hubs/{hubId}/vod_channels
```

According to the Zoom plugin's Events reference in Anthropic's knowledge-work-plugins repository, the listing operation is named `getVODChannels` and the creation operation `createVodChannel`.